# Troubleshooting: The Claude API Cost-per-Task Figure Looks Wrong

Claude API spend is optimized in cost per completed task, so a faulty baseline distorts every later comparison. These four symptoms each have a specific cause.

**The figure describes no real workload.** A support chat and an overnight summarization job were probably averaged together because they share an API key. An interactive path and a nightly job are separate traffic classes, and a blended cost per task means nothing. Compute one figure per class, then profile, rank the cost levers and validate separately for each.

**Dollars are known, but there is nothing to divide them by.** Anthropic's usage and cost reports provide the spend without a paid run. They do not provide the per-task denominator. The count of tasks has to come from the developer or from the application's own logs.

**The figure is far too small for an agent loop.** Check whether the logged `usage` objects were rolled up per request. One task can span many requests, and the rollup belongs at the task level.

**The total is off once prompt caching is on.** All input-side tokens may have been priced at one rate. There are four token counts, each billed separately:

| Token count | Rate |
|---|---|
| Regular input | Base input rate |
| Cache writes | 1.25x input (5-minute duration), 2x input (1-hour duration) |
| Cache reads | A fraction of base input that differs by model |
| Output | Output rate |

A cache-read fraction copied from one model to another can misprice the traffic. Take the rates and multiplier values from Anthropic's pricing page rather than from memory.